# Which Steps Can Wait? Ordering Memory Setup in Managed Agents

Setting up a memory store (public beta) for Claude Managed Agents involves one step that can be skipped, one that cannot be postponed, and one platform check. A memory store is a collection of small text files that stays available from session to session.

**Skippable: seeding.** Seeding means loading content before any session runs. It suits an agent that needs reference material from its first task. In the Python SDK, the store ID is passed positionally, ahead of the keyword arguments, and the memory is created at `path`:

```python
client.beta.memory_stores.memories.create(
    store.id,
    path="/formatting_standards.md",
    content="All reports use GAAP formatting. Dates are ISO-8601...",
)
```

The call returns `409` if a memory already occupies that path. Credentials, API keys and tokens never belong in seeded content, because memories are replayed verbatim into later sessions.

**Not postponable: attaching.** A store becomes part of a session as an entry in the `resources[]` array given to `sessions.create`. That array is the one that also carries `file` and `github_repository` resources. A running session can't pick up a store later, since `sessions.resources.add()` does not take `memory_store`. The application must therefore know which stores a session needs before creating it.

**Check first: where the session runs.** Self-hosted environments follow the same pattern of attaching through `resources[]` at creation, but they accept no resource type other than `memory_store`. A `file` or `github_repository` entry used on a cloud environment does not carry over. On self-hosted environments on Claude Platform on AWS or Claude Models on Google Cloud (Anthropic managed), memory stores are not available at all.